Thread webhooks in Claude Managed Agents (beta) track the threads of a multiagent session:

- `session.thread_created`: an additional agent called by the session's agent is starting work, or the session's advisor is being consulted.
- `session.thread_idled`: an agent in a multiagent interaction is waiting for input.
- `session.thread_terminated`: a child thread was archived or exhausted its retries.

Each thread of a workflow run triggers these three events as well.